Seven phases, with implementation coming fifth, make up a workflow in which Claude is instructed to study the codebase in depth, raise every underspecified detail and design an elegant architecture before building anything. Discovery, Codebase Exploration, Clarifying Questions and Architecture Design come first; Implementation follows; Quality Review and Summary close it out. The sequence belongs to `/feature-dev`, the command of the Feature Development Plugin published in the anthropics/claude-plugins-official repository on GitHub.